A page made in Claude can be placed on a domain that its owner already holds, and so can a website from WeInc. For the WeInc website, using one's own domain falls under Starter, an offering from WeInc. Both jobs are handled from chat with Claude by the marketplace plugin Domain for Anything by WeInc.